**Task depth and latency as deciding questions**

Would a person need to think this task through in depth? What would step-by-step reasoning do to latency? Both questions need an answer, and weighing latency alone leaves out whether the task's complexity warrants the technique at all. A reference answer in the Claude Cookbook "Retrieval augmented generation" guide's evaluation set (July 2024) names them as the two factors for deciding on chain of thought (CoT) prompting with Claude.